**Edits that vanish**

The discount logic that one Claude instance added to an online shop's checkout file is gone. Lars, the shop's only developer, finds that a second instance had been changing tax handling in that same file at the same time.

Lars was running an agent team in Claude Code, where a lead session coordinates several teammate sessions working in parallel. The feature is experimental and is enabled with `CLAUDE_CODE_EXPERIMENTAL_AGENT_TEAMS=1`. Two teammates editing the same file leads to overwrites, so the work has to be broken up so that each teammate owns a different set of files:

```text
Spawn two teammates. One owns src/discounts/, the other owns src/tax/.
Neither edits the other's files.
```

If the changes can't be separated and really belong in one file, a single session or subagents, which work within one session, are more effective than a team.